About one short reply: that is the stated cost of asking for follow-up prompt ideas after a turn. The figure is that low because the question goes to a fork of the session, and the fork shares the prompt cache the session already has. The call that creates the fork is `$.model.fork`, made on the `turn.complete` hook. Both the method and the cost estimate come from the README of next-steps, a community plugin in anthropics/claude-plugins-community.